**We enabled web search in claude.ai admin settings, and Claude in Slack happily summarized an article from search results. Then it said it can't fetch that same URL. Is that a bug?**

No. In Claude Tag channels, web search and network access are separate things. Web search works regardless of the channel's network rules, which is why Claude can answer from search yet fail to fetch the very page it found. Enabling web search in claude.ai admin settings doesn't open network access for channels. A channel session's outbound access is deny-by-default, so the host has to be allowed separately. If Claude's built-in fetch tool is what fails in an Anthropic-hosted environment, give the channel an environment that allows the host, then test in a new thread.